`deployment_run.failed` and `deployment_run.succeeded` describe only whether a scheduled run created its session in Claude Managed Agents (webhooks in beta). After `deployment_run.failed`, no session was created, and fetching the deployment run returns the error details. After `deployment_run.succeeded`, follow the session's work by subscribing to session events or by fetching the deployment run for its `session_id`. That field is `sessionId` in Java, `sessionID` in PHP, and `SessionID` in C# and Go.